An inline agent, in Claude Managed Agents (beta), is an agent that a dynamic workflow defines itself. On the run's thread, its `agent` object has `type: "inline"` and shows the `name`, `description` and `system` that the workflow gave it. The remaining fields report what that agent runs with. Three fields are missing from an inline agent: `id`, `version` and `multiagent`. Client code should check `agent.type` before it reads any of them.